**Worked example: costing a nightly summarization job on Claude Sonnet 5.5**

Suppose a job on the Claude API sends 10 million input tokens to Claude Sonnet 5.5 each month and receives 2 million output tokens. Prices are quoted per MTok, meaning per million tokens.

*Base cost.* Input is $2 / MTok and output is $10 / MTok, so the month costs 10 × $2 + 2 × $10 = $40.

*With the Batch API.* Batch requests get a 50% discount on input and output, which brings the same volume to $20.

*With prompt caching.* A cache read on Claude Sonnet 5.5 costs $0.10 / MTok, which is 5% of its base input price. That percentage differs by model, so it can't be carried over to a comparison with another model. Take the other model's figures from the Pricing page at https://platform.claude.com/docs/en/about-claude/pricing, the full price list for Claude models, which includes batch discounts and prompt caching rates.

*How long the estimate can apply.* Claude Sonnet 5.5 has the status Active (legacy), and its retirement is not sooner than September 28, 2027. Anthropic suggests considering a migration to Claude Sonnet 5.6, whose base price is also $2 input and $10 output per MTok. To see where any candidate model stands, use "Model deprecations" at https://platform.claude.com/docs/en/about-claude/model-deprecations. It lists lifecycle status and retirement commitments for every Claude model.

*What the estimate names.* Write the exact model ID, `claude-sonnet-5-5`, at the top of the estimate so that readers know which model the prices belong to. Anyone who asks how that ID relates to aliases and pinned snapshots will find the explanation under "Model IDs and versioning" at https://platform.claude.com/docs/en/about-claude/models/model-ids-and-versions.